Mei was added to her company's Claude Team plan this morning. When she tries to sign in from her terminal, the option to use the work account never shows up.

When Claude Code doesn't offer the preferred Team or Enterprise account for authentication, the remedy is to update Claude Code, in this order:

1. Log out of the active session completely with the `/logout` command.
2. Run the update:

```
claude update
```

3. Restart the terminal completely, which is needed for the change to take effect.
4. Run `claude` and select the correct account.

Mei should not skip the full terminal restart between updating and starting the new session. Once she selects her Team account in the last step, she can use Claude Code under the company's plan.